How many workspaces does the integration need? That question settles the scope of a personal or service account key that takes over from a legacy workspace API key on Claude Platform. If one workspace is enough, the new key should be scoped to the same workspace as the old key. Only when the integration needs more than one workspace should it get the other option, a key scoped to the organization, which works in several workspaces and names one on every Claude API request.